Past sessions, upcoming sessions and transcripts are the three subjects found in the names of a set of meeting tools available to Claude. The exact identifiers are `meetings_list_past_sessions`, `meetings_list_upcoming_sessions` and `meetings_get_transcript`. They account for three of the eight tools on the Claude marketplace listing of Zocks, which gives Claude access to client data that financial advisors depend on.